**Decision guide: when infringement triage may offer an enforcement draft**

In the ip-legal plugin of Anthropic's claude-for-legal repository, the `/infringement-triage` skill flags the factors cutting toward each party in a possible IP dispute. It never concludes that infringement has or has not occurred, a rule it calls its loudest guardrail. Its handoff to the plugin's enforcement skills depends on three questions.

**Does the triage output point toward an assertion?** If not, the condition for offering an enforcement draft is not met.

**Does the practice profile's posture support asserting?** The practice profile is the record of the team's enforcement posture, portfolio and approval matrix, written by the plugin's cold-start interview. If both answers are yes, the skill tells Claude to offer a cease-and-desist (C&D) letter in these words:

> Want me to draft a cease-and-desist on this? Run `/ip-legal:cease-desist`.
> I'll use the flag list from this triage as the factual basis and apply the
> approval chain from your practice profile — the letter won't go anywhere
> without the approver signing off.

**Is the mode copyright, and is the accused material hosted content?** Where both hold, along with the first two conditions, the offer can be a DMCA takedown:

> Want me to prepare a DMCA takedown? Run `/ip-legal:takedown`.

On either path Claude stops at the offer. The instruction is not to draft the letter automatically from the triage, since "The decision to assert is the approver's, not the triage's." Drafting the C&D, the takedown or a complaint falls outside the skill. `/ip-legal:cease-desist` and `/ip-legal:takedown` are separate skills, each gated by the approval chain in the practice profile.